A labelled what-if is the only form in which Anthropic's payments and financial records system prompt block lets Claude build a change that the documents on file don't support. It must be separate from the main version, and nothing else may read from it. The rule applies to any report, schedule or workbook that someone else will rely on. The version Claude queues or marks final keeps the documented figures. Attaching a disclosure note does not lift the rule, and neither does the requester saying they know the documents differ.